**I'm new to this story. Was the risk analyst project Millennium's first time using Claude?**

It wasn't. Millennium, the alternative investment management firm, was an early adopter of both Claude and Claude Code, according to Anthropic. By August 2026, when Anthropic announced the digital risk analyst the two companies were co-developing, both products were already used broadly across Millennium, from trading desks and engineering to core business functions. The digital risk analyst builds on that existing adoption by applying Claude to the analysis of risk positions.